A developer who needs embeddings (vectors that let software compare texts by meaning) alongside Claude has to use an outside vendor, since Anthropic does not provide an embedding model. Voyage AI is one such vendor. For general-purpose work, the choice among its recommended models follows the priority. When quality matters most, pick `voyage-4-large`. Where response time and spending must be as low as possible, `voyage-4-lite` fits. For a middle position between quality and efficiency, use `voyage-4`.